**Where authorization lives for non-human identities in the Claude API**

Federation rules hold the authorization for a non-human identity in the Claude API, because authorization sits on whatever references the identity. The identity being referenced is deliberately minimal: a name and the organization it belongs to, which is the caller's organization. Questions about what it is authorized for are therefore answered by the federation rules that reference it. This named, pure identity is called a service account.